The `else` branch after `errors.As(err, &apierr)` is where Claude API Go SDK code deals with transport-level failures. Here `apierr` is an `*anthropic.Error`, the type used for all non-2xx API responses. If the match fails, the error is not an API error response at all; an example is a `*url.Error` wrapping a `*net.OpError`.

```go
_, err := client.Messages.New(ctx, params)
if err != nil {
    var apierr *anthropic.Error
    if errors.As(err, &apierr) {
        // API error response: branch on apierr.StatusCode
    } else {
        // transport-level error (*url.Error wrapping *net.OpError, etc.)
    }
}
```